**When the `mcpdod` background process ends**

Roughly one minute after its final connection closes, the background process behind the experimental MCP Inspector client `mcpdo` exits without any command from you. That process is `mcpdod`, the daemon that keeps connections to MCP servers open. To see the idle countdown, the connections it holds, and whether it is running at all, use `mcpdo daemon status`. To close all connections and end the daemon yourself, use `mcpdo daemon stop`.